`thinking.block_binding.prefix_mismatch_behavior` set to `"drop_block"` tells the Claude API to drop the thinking blocks that an edit to `tools` has invalidated. It lets a conversation with thinking blocks continue after the advisor tool (beta) is removed or its definition is changed. Set it on the request that makes the edit and on every later request in that conversation. The setting is itself in beta and requires the `thinking-binding-controls-2026-08-01` beta header.